After registering a Slack app for a brewery's batch-monitoring agent, a developer holds a pile of values: two addresses, two tokens, an expiry time, a client ID, a secret and some permissions. He needs to know how they are arranged.

A Claude Managed Agents vault stores them as an `mcp_oauth` credential, the OAuth login for an MCP server, nested three levels deep. In the Ruby SDK, under `client.beta`:

```ruby
credential = client.beta.vaults.credentials.create(
  vault.id,
  display_name: "Alice's Slack",
  auth: {
    type: "mcp_oauth",
    mcp_server_url: "https://mcp.slack.com/mcp",
    access_token: "xoxp-...",
    expires_at: "2026-04-15T00:00:00Z",
    refresh: {
      token_endpoint: "https://slack.com/api/oauth.v2.access",
      client_id: "1234567890.0987654321",
      scope: "channels:read chat:write",
      refresh_token: "xoxe-1-...",
      token_endpoint_auth: {
        type: "client_secret_post",
        client_secret: "abc123..."
      }
    }
  }
)
```

The outer level, `auth`, holds `type`, `mcp_server_url`, `access_token`, `expires_at` and `refresh`. The middle level, `refresh`, holds `token_endpoint`, `client_id`, `scope`, `refresh_token` and `token_endpoint_auth`. The innermost level, `token_endpoint_auth`, holds its own `type` and the `client_secret`.